**Self-check: predicting results from the workspace rate limits list**

Each exercise refers to this Python SDK code for the Claude Rate Limits API, run with Admin API credentials. It prints only inherited limits, meaning those the workspace takes from its organization instead of overriding with a stored value.

```python
import anthropic

client = anthropic.Anthropic()

rate_limits = client.organization.workspaces.rate_limits.list(
    "wrkspc_01JwQvzr7rXLA5AGx3HKfFUJ", include_inherited=True
)

for entry in rate_limits:
    for limit in entry.limits:
        if limit.source.type == "organization":
            print(entry.group.type, limit.type, limit.value)
```

**1. The results span several pages. What must be added?**
Nothing is missing. Iterating over the result of `list` fetches more pages as they are needed.

**2. On one model group, the organization has values for `requests_per_minute`, `input_tokens_per_minute` and `output_tokens_per_minute`, and the workspace overrides the first. How many items are in `entry.limits`, and how many print?**
There are three items, and two print. Each limiter type appears once, carrying the workspace's override if one is stored and the organization's value if not.

**3. The workspace overrides a limiter type for which the organization has no value. Is it in `entry.limits`?**
Yes. The array covers every type the organization has a value for on the group, plus any type the workspace overrides. The filter skips it because its `limit.source.type` is `workspace`.

**4. Seconds earlier, an update request cleared the `requests_per_minute` override, yet this code doesn't print that type as inherited. Did the update fail?**
The output doesn't prove that. A list request made right after an update may not show the change yet, while the update's response does include it. Check that the cleared type is absent from `limits` in that response.